**NetSuite SuiteSkills: What the Plugin Contains**

NetSuite SuiteSkills is a plugin listed in the Claude marketplace at claude.com/marketplace/plugins/netsuite-suiteskills. Its listing summarizes it in one line: "NetSuite skills for insights and workflows across your business."

The plugin is made up of skills. Each skill has a name and a short description that says what it is used for. The listing shows five of them:

1. netsuite-suiteskills-customers-sales
2. netsuite-suiteskills-finance
3. netsuite-suiteskills-onboarding
4. netsuite-suiteskills-operations
5. netsuite-suiteskills-workforce

Four of these names point to an area of business work. The exception is netsuite-suiteskills-onboarding, whose purpose is orientation, either to SuiteSkills itself or to a connected NetSuite. Its description ties it to what a user asks. It applies when the user asks to get started, asks "what can I do," reports having just connected, asks which skills are available, or asks where to start.

The workforce skill shows how an area skill is described. The entry for netsuite-suiteskills-workforce names five Workforce tasks: Payroll Clarity Readiness, Absence Management Advisor, Benefits Portfolio Monitor, Time Approval Review and Time Entry Creation. The list is followed by an instruction to Claude, "Select the matching runbook." A runbook is a written procedure for carrying out a task, so the instruction has Claude pick the procedure that fits the request.